Suppose your self-hosted Claude Managed Agents server, on 0.16.0 or an earlier release, reaches its inference provider through an `anthropic-messages` model gateway that won't accept streaming. Upgrading without a settings change can leave the new release's model calls failing. The remedy is on the server side and takes one setting: give `inference.gateway.streaming` the value `false`.